An agency media buyer named Tomás has forty new images and clips to load for a furniture retailer's spring sale. He would like an AI agent to handle the uploading and campaign setup, but he worries that an ad with the wrong image could start running before he has looked at it.

The Claude marketplace listing for Lena, a plugin by Extuitive for Meta (Facebook and Instagram) advertising, addresses both points in its opening lines: "Bulk-upload ad creative and build campaigns from your AI agent. Every ad lands paused, ready to review." Tomás can upload the creative in bulk and have the campaigns built from the conversation. Because each ad arrives in a paused state, according to the listing, he gets the chance to review it before it runs.